**`LISTENERS_SPEC.md`**

`LISTENERS_SPEC.md` is the file in the project root that the listener-creator skill of Anthropic's email-agent demo names as the full specification for listeners, the TypeScript files that monitor email events and run custom actions. According to the skill, which lives in the claude-agent-sdk-demos repository, the file gives complete details on all event types, complete type definitions, the ListenersManager implementation, advanced examples and error handling patterns.